**Q: A colleague told me Clawifi is one of Anthropic's own plugins, since it has some kind of Anthropic badge in the Claude marketplace. Is that right?**

No, Anthropic is not listed as the maker. Clawifi is a plugin in the Claude marketplace, and its listing credits ReARC Labs Inc. as the company that made it. The badge your colleague noticed reads "Anthropic verified". That label and the maker credit are two separate items on the Clawifi listing: one says the plugin is "Anthropic verified", and the other says "Made by ReARC Labs Inc." If you need to record who built Clawifi, the name to write down is ReARC Labs Inc.